Ken sells handmade furniture and wants to know whether a product's margin is too thin to match a competitor's price cut. His books are in QuickBooks, and a profit and loss summary showing zero expenses would make every margin look wonderful. The marketing-monday skill in Anthropic's Small Business plugin warns Claude about this case: do not read expenses or margin from the QuickBooks P&L summary. The summary's `totalExpenses` field can be zero even when real expense rows exist. The skill says to total the rows or `monthlyBreakdown` instead. The plugin documents the problem as Trap 2 in its shared file `shared/quickbooks-report-traps.md`. For Ken's weekly growth brief, any expense or margin figure should come from those summed numbers.